# Go-live checklist: what each grant test must show

Before agents on self-hosted Claude Managed Agents rely on a workload authorization grant (beta), run these tests in order. A grant lets the server get an OAuth token for the agent through a `wag` vault credential. "Entry" means the agent's declaration of the MCP server.

| # | Session setup | Required evidence |
|---|---|---|
| 1 | Only the grant's vault. Ask for an MCP tool and confirm the tool call if it waits. | An `agent.mcp_tool_result` event with the tool's answer |
| 2 | No vault | A `session.error` event showing `no credential is stored` for this entry |
| 3 | Same entry and vault, with an agent that the authorization server doesn't know | Server log: `cause` of `grant_refused`, `answer` of `invalid_grant` |
| 4 | Allowed agent, with a test vault whose credential adds only an existing scope that the agent can't have | Server log: `cause` of `grant_refused`, `answer` of `invalid_scope` |

Record the session IDs of tests 3 and 4, since they are how you find the lines in your servers' logs. If test 4 doesn't log the refusal, it passes only when the authorization server's administrator confirms that the token was issued without that scope.

**One failure resets the whole list.** Fix the cause, wait 5 minutes, and repeat every test in new sessions.

**If the `wag` credential replaces another credential,** finish the cleanup too. Once nothing uses the earlier secret, revoke it where it was issued. Then delete its credential, because archiving can leave a secret stored.